**MCP server requirement of the clinical-trial-protocol skill**

The clinical-trial-protocol skill in Anthropic's anthropics/healthcare repository requires an MCP server, which it queries for protocol research. An unavailable server is detected in Step 1, the step that researches similar protocols. The skill then displays an error with installation instructions and allows the user to retry after installing the server. Its error-handling rules state: "No fallback available - MCP server is required for protocol research".